Opus and Sonnet models supported by the MCP connector, the beta feature that connects the Messages API to remote Model Context Protocol servers, number eleven. Seven are Opus: `claude-opus-5-6`, `claude-opus-5-5`, `claude-opus-5`, `claude-opus-4-8`, `claude-opus-4-7`, `claude-opus-4-6` and `claude-opus-4-5-20251101`. Four are Sonnet: `claude-sonnet-5-6`, `claude-sonnet-5-5`, `claude-sonnet-5` and `claude-sonnet-4-6`.